How a new reference dataset is delivered decides how the anthropics/healthcare fraud-detection skill handles it. A zip nested inside a zip calls for `mcd-coverage`, and a dataset looked up by title in data.json calls for `cms-catalog`. A document that pdftotext should turn into `policy/*.txt` is marked `pdf`. An archive to unzip before ingest is `zip`, while a file stored unchanged is `csv`. Picking one of these five is step one of adding a dataset, and the field that holds the choice is `kind`.